**After `setup init` created my MCP tunnel, should I copy the `tnl_` ID somewhere and feed it back in on later runs?**

You don't have to, provided later runs use the same output destination. The setup component for MCP tunnels on Claude Platform (research preview) creates a tunnel when `--tunnel-id` is omitted, but a tunnel ID already stored in the output is reused on re-runs. A second `setup init` pointed at the same `dir:/path` or `k8s-secret:NAME` therefore works with the original tunnel and doesn't add another.

The reuse depends on the ID being in that destination. If you switch `--output` to an empty location and want the same tunnel, pass the ID with `--tunnel-id` or `TUNNEL_ID`.